Each Monday, Yuki, a product manager, pastes ticket summaries and wiki pages into Claude to draft a status report. The issue tracker and the wiki both sit behind the company firewall, and her developer colleague is deciding how to connect them properly.

The better choice is an MCP Bundle (MCPB), a `.mcpb` file that installs a local MCP server in Claude Desktop, over a remote connector hosted on servers and reached via HTTPS. MCPB is the option for access to systems behind a firewall, such as an issue tracker, internal wikis, and private databases, because its server runs on the user's machine over stdio. MCPB is also the option when zero-trust compliance inside corporate network boundaries is needed, or for privacy-sensitive operations that should not leave the user's machine. Yuki's colleague builds a stdio server and packs it for her.